# How to manage organization webhook endpoints and telemetry workspace lists in the Claude API

The Claude API's beta Organization endpoints let an organization maintain its webhook endpoints and the workspace list of each telemetry destination. The steps below cover both.

## Webhook endpoints

1. **Create one.** Send `POST /v1/organizations/webhooks`.
2. **See what exists.** `GET /v1/organizations/webhooks` lists the organization's webhook endpoints, and `GET /v1/organizations/webhooks/{webhook_endpoint_id}` retrieves a single one by ID.
3. **Change it.** Send `POST /v1/organizations/webhooks/{webhook_endpoint_id}` with just the fields that should change. Any field that the request leaves out is not changed.
4. **Replace the signing secret.** Call the regenerate route shown below. The old secret stops working immediately, and this response is the only place where the new secret is returned, so save it from the response.
5. **Delete it.** Send `DELETE /v1/organizations/webhooks/{webhook_endpoint_id}`.

```
POST /v1/organizations/webhooks/{webhook_endpoint_id}/regenerate_signing_secret
```

## Telemetry destination workspaces

A telemetry destination is an OpenTelemetry destination registered for the organization, and it has a workspace list. Three routes work on that list:

```
GET    /v1/organizations/telemetry_destinations/{destination_id}/workspaces
POST   /v1/organizations/telemetry_destinations/{destination_id}/workspaces/{workspace_id}
DELETE /v1/organizations/telemetry_destinations/{destination_id}/workspaces/{workspace_id}
```

Use the `GET` to read the list, which comes back with the newest entry first. The `POST` adds the one workspace named in the path, and the `DELETE` removes that one workspace. Each add or remove request handles a single workspace, so putting two workspaces on a list through this route takes two `POST` requests.